Field technicians at an elevator maintenance company start Cowork jobs from their phones, dispatchers talk to Claude in Slack, and planners use projects. A developer wants three tabs in a viewer, one for each kind of work. The Compliance API remote session endpoints on Claude Platform (`/v1/compliance/apps/sessions/remote`, Claude Enterprise organizations only) supply the sorting key in `product_surface`. The value `cowork_remote` marks Cowork sessions in the cloud, including those started on claude.ai web or mobile and cloud runs of Cowork scheduled tasks. The value `claude_tag` marks Claude Tag sessions started in Slack. The value `claude_projects` marks sessions in the new projects experience, meaning a project's conversation and its threads. Cowork coverage is stable, while coverage of Claude Tag and the new projects experience is in beta.